**Does keeping old messages cancel the savings?**

A data analytics assistant launches slow queries as async tools, calls that can return several `tool_result` blocks over time. One query still had `status: "running"` when threshold compaction (beta, the `compact_20260112` edit on the Claude Messages API) produced its `compaction` block. The developer knows the earlier messages must stay, and worries that resending them restores the full token count.

If the block has a summary, it doesn't. Among the kept messages, only the running call and its latest result count toward input tokens. Claude still receives both of them.

Keeping the messages also lets the query finish normally. The call accepts its later results whether or not the block contains a summary. The developer therefore leaves the list intact, passes the block back after the original messages, and sends the query's later `tool_result` blocks as usual.